**What ready-made reply templates come with the /draft-response skill in Anthropic's customer-support plugin? I'm trying to work out whether it covers the awkward messages my team writes every week.**

Several of the common hard cases are covered. The `/draft-response` skill, part of the customer-support plugin in Anthropic's knowledge-work-plugins GitHub repository, has a template for acknowledging a billing or account issue, one for answering a feature request that won't be built, one for communicating an outage or incident, and one for following up when a customer has gone silent. A template for acknowledging a bug report sits alongside these. Each is a fill-in message with bracketed placeholders such as `[Name]` and `[Your name]`, which get replaced with the details of the case.